An editor plugin written by Kenji needs two kinds of news from its Model Context Protocol (MCP) server: when the set of available tools changes, and when the project's configuration file is edited. He wonders whether that takes two separate requests. In MCP version 2026-07-28, one `subscriptions/listen` request covers both, because its `notifications` filter (a `SubscriptionFilter`) can combine fields:

```json
"notifications": {
  "toolsListChanged": true,
  "resourceSubscriptions": ["file:///project/config.json"]
}
```

Here `toolsListChanged` opts the plugin in to `notifications/tools/list_changed`. The `resourceSubscriptions` array subscribes it to `notifications/resources/updated` for `file:///project/config.json`. Prompt list changes and resource list changes are absent from the filter, so the server MUST NOT send those on this stream. Kenji puts this object in the request's `params`, beside the required `_meta` field.